**Starting an account-locked runner with Anthropic-managed git**

Suppose you want a Claude Code self-hosted runner that is locked to one account and lets Anthropic handle git for its sessions. Open a shell on the runner host inside a container or as a dedicated user. Your own user is not safe here, since the runner will delete and replace the global git config of whoever runs it. Fill in a writable directory and your email, then start `claude self-hosted-runner` with `--use-anthropic-git-proxy`:

```bash
claude self-hosted-runner --environment-secret-file '/etc/claude/environment-secret' --base-dir '<writable-dir>' --lock-to-account '<your-email>' --use-anthropic-git-proxy
```

Self-hosted environments are a Team and Enterprise public beta.